Anders is adding screen presentations to a design-critique app. He needs the page to show a presenter's screen when it appears, tell a presenter who has been cut off, and notice when the rules about presenting are altered.

The Zoom Video SDK for Web has three Share-category events for this, listed in the event-handling guide of the partner-built Zoom plugin in Anthropic's knowledge-work-plugins repository. `active-share-change` fires when someone starts or stops sharing. `passively-stop-share` fires when the user is forced to stop sharing. `share-privilege-change` fires when share settings change. For the first, the guide's example reads `state` and `userId`, attaches the share view when `state` is `'Active'`, and detaches it otherwise:

```javascript
client.on('active-share-change', async (payload) => {
  const { state, userId } = payload;
  if (state === 'Active') {
    const element = await stream.attachShareView(userId);
    document.getElementById('share-container')?.appendChild(element);
  } else {
    await stream.detachShareView(userId);
  }
});
```